**Webflow's visual editor and agent-built work**

Webflow's visual editor is where anything an agent builds through Webflow MCP opens. There the user reviews the work and adjusts it before publishing. The Webflow listing on the Claude marketplace adds that the user can open the editor whenever they want to take over by hand. Webflow MCP is the connection that links Claude directly to the Webflow website platform.